**Q: I work with health data a fair amount. My understanding is that the Flexpa connector for Claude shows lab values with their normal ranges and also lets me search the text of my notes. Is that accurate?**

That is accurate. Under results, the Flexpa connector for Claude lets you ask about your lab panels and individual observations, and these come with reference ranges and abnormal flags.

Documents form a separate category in Flexpa's Claude marketplace listing. It includes your clinical notes and other documents, with full text search. That search runs across your whole record. Both categories become available after you authorize Flexpa to retrieve your record, and Flexpa notes that the connector is for reviewing your own records and does not provide medical advice.